MCP servers used with self-hosted Claude Managed Agents can write an access token into an answer, a tool result for instance. Your Managed Agents server doesn't always remove it. A token that stays in the answer becomes part of the session history and spreads with it. It reaches your inference provider (the service that answers model calls), the workers, your database, the database's backups, and anyone who can read the session.